**Q: Users keep complaining about approval prompts in unified Claude. Is there one switch that explains all of them?**

No, there are two different complaints, and each leads to its own place in Claude Enterprise Organization settings. Ask the user what is triggering the prompt.

- **A connector is blocked, or asks for approval every time:** check the connector policies and whether **Always allow for connector tools** is on.
- **Claude keeps asking to approve actions:** check whether **Automatically approve** mode is allowed.

Some prompting is expected. In unified Claude, where chat and Cowork are one experience, Claude by default works on files and code in its cloud workspace on its own and asks before most actions outside it. The organization decides whether users can change that.